**Which Claude model to start with for a typical task**

For work on the Claude API that is neither a high-volume production workload nor a simple, speed-critical job, the default choice is Claude Opus, with model ID `claude-opus-5-6`. Budget $4.00 for each million tokens sent in and $20.00 for each million tokens generated. At those rates, 1M input tokens plus 1M output tokens come to $24.00. In the Python SDK, the model is selected by passing `model="claude-opus-5-6"` to `client.messages.create()`.